Up to 30 days is how long data in Claude's code execution containers is retained. Programmatic tool calling, the Messages API feature in which Claude invokes your tools from a script, uses those same sandbox containers and so carries the same retention period. For that reason its zero data retention status on Claude Platform is "Not eligible."